# Enterprise Frontier Safeguards and customer-owned storage

Enterprise Frontier Safeguards (EFS) is a form of Zero Data Retention (ZDR) for eligible organizations that use Claude's most capable models. It launched in beta on November 23, 2026, on three platforms: Claude Platform, Claude Platform on AWS, and Claude Models on Google Cloud (Anthropic managed).

The arrangement depends on who holds the data. Anthropic does not retain the organization's prompts and responses. Encrypted copies of them are written to a bucket in the organization's own cloud account, and these copies are called Sealed Safety Data. This explains a boundary that is easy to miss. When a workspace uses Anthropic-managed storage, Anthropic is the party storing that workspace's Sealed Safety Data, and so the workspace is not on EFS.

For a project on Google Cloud's Agent Platform, the storage is configured through the data controls API, added in beta on November 24, 2026. It sets two kinds of resource that EFS uses for the project: Cloud Storage buckets and Cloud KMS keys. Setting either one requires approval from Anthropic.

A bucket used as customer-owned storage is also checked by Anthropic every day, and organization webhooks, which are in beta, report on that check through two event types:

- `external_storage.failed` is sent when the bucket fails the daily check.
- `external_storage.recovered` is sent when the bucket passes again.

The two events form a pair. An operations team can open an alert on receiving the first and close it on receiving the second, which gives a record of how long a bucket was failing the check.